A skeptical data engineer is told that one of her inventory agent's tools should be deleted, and she wants proof before agreeing.

In the StockPilot workshop (anthropics/cwc-workshops, `agent-decomposition`), Claude Code is instructed to provide it. The workshop's `.claude/CLAUDE.md` says "Show, don't just tell" and asks that each lesson rest on something the learner can see. It gives three cases. Before deleting the `list_low_stock` tool, Claude Code should run it and show the 400-row output. Before enabling the `forecasting` skill, it should open that skill's `SKILL.md` file and quote the JSON contract that fixes the handoff. Before claiming "this is slow," it should count tool calls in the actual transcript.

This evidence comes after a short explanation and before the edit, so the engineer sees the 400 rows while the tool still exists.